**Q: A server sent my MCP client a sampling hint for `gemini-1.5-flash`, but I only have Claude models hooked up. What am I allowed to do?**

You may substitute a comparable model. Under Model Context Protocol (MCP) version 2026-07-28, a client MAY map `ModelHint.name`, the model-name hint inside a server's `ModelPreferences` for `sampling/createMessage`, to a different provider's model name or to a different model family. The condition is that the replacement fills a similar niche. For instance, `gemini-1.5-flash` could match `claude-3-haiku-20240307`. This mapping is optional and comes in addition to the usual rule, under which the client SHOULD treat the name as a substring of a model name. `ModelHint` is deprecated as of protocol version 2026-07-28 (SEP-2577) and remains in the specification for at least twelve months.